**Worked example: a connector options table with four systems**

Suppose a plant running the `onboarding` skill of the Claude for Manufacturing plugin names Limble CMMS, SolidWorks, Epicor Kinetic and a homegrown MES in Step 1. None of them is among the four supported connectors (Microsoft 365, Oracle NetSuite, Infor M3, Autodesk Fusion), so Step 12 reviews all four once the list of gaps has been delivered. The step only reports, leaving the choice to the plant and connecting nothing. The skill's own sample output has one row per system:

| System | What exists | Route | Next step |
|---|---|---|---|
| Limble CMMS | Vendor-published MCP (registry) | `custom-connector` | Say "connect Limble" when a Limble Super User is available |
| SolidWorks | No vendor MCP found | Export (already running) | Nothing needed; revisit if a vendor MCP appears |
| Epicor Kinetic | REST API (registry, tier 3) | `custom-connector` | An Epicor API user with read access to jobs and parts |
| Homegrown MES | Nothing published | Export (already running) | The plant's own developer is the source of truth |

The Limble row comes from the registry, the file `reference/known-systems.md` in the `custom-connector` skill. For a row under "Vendor-published MCP — add via custom-connector", Claude is told to say that a vendor-published MCP (Model Context Protocol) server exists, give the address as the row states it, name `custom-connector` as the route, and quote the row's notes with nothing added.

Epicor Kinetic shows the no-MCP case. The step gives an access tier (REST API, OData, SQL or export) and what `custom-connector` would need from the plant, here an API user. A read-only database view or an export path are other possibilities.

Two of the three permitted routes appear above. The third, planned, applies when the plant has said it is moving systems.